**Q: I'm looking for the Routines toggle in our Claude Enterprise custom roles. I want it off for one group. That only affects Claude Code, right?**

The capability is now called Scheduled tasks (it was Routines), and it reaches further than Claude Code. It lets members create scheduled and webhook-triggered routines that run Claude Code autonomously in the cloud.

Turning it off has two additional effects: it also turns off scheduled tasks for Cowork in the cloud, and it turns off scheduled routines in the new unified Claude experience, which combines chat and Cowork. Check whether the group relies on either before you change the role. The restriction applies to members whose role is "Custom," and only if none of their other custom roles grants Scheduled tasks.